**Non-default `temperature`, `top_p` or `top_k` before version `2026-10-21`**

On Claude API versions earlier than `2026-10-21`, whether `temperature`, `top_p` or `top_k` triggers an error depends on the model and on the value. With Claude 4.7 and later models, and with Claude Mythos Preview, setting any of the three to a non-default value returns a 400 error. An older API version is therefore no workaround for these models. From the model-specific rule, version `2026-10-21` goes further and removes the parameters for every model.